**Web Search and Web Fetch in Claude Desktop**

Web Search and Web Fetch are the two tools built into Claude Desktop for reaching the web. Web Search runs a search-engine query and returns ranked results. Web Fetch takes a specific URL and retrieves its contents. In Claude Desktop on third-party (3P), the configuration governs both tools. Search depends on which inference provider is configured. Fetch depends on the egress allowlist that the administrator sets, or on the organization's own MCP server if Web Fetch is routed through it.